**Q: We've run the Zoom Meeting SDK for Web for a while and are moving to 5.x. Does the signature we pass need to change?**

Its format does. According to the troubleshooting guide in the Zoom plugin from Anthropic's knowledge-work-plugins repository, v5.0.0 and later require an appKey prefix on the signature, and the bare pre-5.0 format is listed as one cause of "Signature is invalid" (Error 3712). The guide also states that the signature must be signed with the HS256 algorithm, since using another algorithm produces the same error.

```javascript
// WRONG (pre-5.0 format)
signature: "eyJhbGc..."

// CORRECT (5.0+ format)
signature: "appKey:sdkKey.eyJhbGc..."
```

```javascript
// MUST use HS256
jwt.sign(payload, secret, { algorithm: 'HS256' });
```